A team lead is giving a short demo and wants the parallel Claude Code workers shown in separate panes just this once. Her plan was to edit her settings file before the demo and undo the edit afterward. She searched `claude --help` for a shortcut and found nothing.

A flag exists for this. Claude Code agent teams, an experimental feature enabled with `CLAUDE_CODE_EXPERIMENTAL_AGENT_TEAMS=1`, accept the display mode for a single session on the command line:

```bash
claude --teammate-mode auto
```

The `--teammate-mode` flag is experimental and doesn't appear in `claude --help`, which explains her empty search. With `auto`, teammates open in split panes when Claude Code runs inside tmux or iTerm2, and run in-process, inside the main terminal, in other terminals. She starts the demo inside tmux to get the panes.